The team's new server is connected and idle, and Olu, a mobile developer, can't work out how to make Claude's next job run there instead of on Anthropic's machines. He has been looking for a command on the server, but the choice is made in the browser.

His team has a Claude Code self-hosted environment (public beta on Team and Enterprise plans), where a runner process on their host executes cloud sessions. To route a session to it, Olu starts a session at claude.ai/code and selects the environment in the environment picker. Self-hosted environments appear there alongside Anthropic-hosted ones.

For a first test session, the repository matters. He should pick a public repository, or one that the runner host can already clone by its HTTPS URL without being asked for credentials. An SSH key on the host isn't enough by itself, because the runner clones the repository's `https://` URL.